**Is the claude-cookbooks `review-pr` command allowed to run any shell command it likes?**

Its frontmatter doesn't list general shell access. The `allowed-tools` line in `.claude/commands/review-pr.md` (anthropics/claude-cookbooks) names six specific Bash patterns plus five other tools:

```
allowed-tools: Bash(gh pr checkout:*), Bash(gh pr diff:*), Bash(gh pr view:*), Bash(gh pr review:*), Bash(git diff:*), Bash(git log:*), Task, Read, Glob, Grep, AskUserQuestion
```

Four of the Bash entries cover GitHub CLI pull request subcommands (checkout, diff, view and review), and two cover git (`git diff` and `git log`). The remaining entries are `Task`, `Read`, `Glob`, `Grep` and `AskUserQuestion`.